**`distinct_shared_artifacts_viewed_count` is null for every single user. Bug, or do I need another scope?**

Neither. In the List User Activity response (`GET /v1/organizations/analytics/users`), the field `chat_cowork_unified_metrics.chat.distinct_shared_artifacts_viewed_count` is always null, because views of shared artifacts are not currently measured. The endpoint is for organizations on a Claude Enterprise plan and needs an API key with the `read:analytics` scope; if rows are coming back, access is not the cause of the null. The surrounding `chat` object reports chat activity recorded while members had Chat and Cowork unified (Cowork's features inside claude.ai chat) turned on. A null here means no measurement exists, so it doesn't show that nobody viewed a shared artifact.